**Sending a version string or beta values when listing service accounts**

A request that lists an organization's service accounts through the Claude API may carry a version string and may carry an array of `AnthropicBeta` values, and both are optional. The string goes in the `anthropic-version` header, while the array goes in `anthropic-beta`. Both headers are defined for the beta List Service Accounts endpoint, `GET /v1/organizations/service_accounts`, which separately requires an `org:admin` OAuth access token.